**What AWS needs before the Claude Office add-ins can call Bedrock**

For Claude for M365 to reach Amazon Bedrock without intermediaries, AWS has to trust tokens from Microsoft Entra ID and offer a role that can invoke models. That means an IAM OIDC identity provider plus a role granting `bedrock:InvokeModel` and `bedrock:InvokeModelWithResponseStream`, whose trust policy names the add-in's application ID. An admin gets both, along with the add-in manifest and Azure admin consent, by choosing Bedrock direct in the `claude-for-msft-365-install` plugin's wizard, `/claude-for-msft-365-install:setup`.